`GetAudioDeviceTestHelper()` is the method on the root SDK object that leads to microphone and speaker tests in the Zoom Video SDK for Windows. Its name begins with a capital G, unlike `getAudioHelper()`. It returns an `IZoomVideoSDKTestAudioDeviceHelper*`, on which `startMicTest()` begins a microphone test and `startSpeakerTest()` begins a speaker test.

```cpp
sdk->GetAudioDeviceTestHelper()->startMicTest()
sdk->GetAudioDeviceTestHelper()->startSpeakerTest()
```